Claude Fable 5.1 has three model ID forms, depending on the platform:

| Platform | Model ID |
| :---- | :---- |
| Claude API | `claude-fable-5-1` |
| Microsoft Foundry | `claude-fable-5-1` |
| Claude Platform on AWS | `claude-fable-5-1` |
| Claude Models on Google Cloud (Google managed) | `claude-fable-5-1` |
| Claude Models on Google Cloud (Anthropic managed) | `claude-fable-5-1` |
| Amazon Bedrock | `anthropic.claude-fable-5-1` |
| Amazon Bedrock (bedrock-runtime) | `global.anthropic.claude-fable-5-1` |

Only the two Amazon Bedrock entries add a prefix to the plain ID.